# Exercise: diagnose six failed Claude Enterprise sign-out requests

Each case below is a call to the Admin API sign-out endpoint, in beta for Claude Enterprise organizations. A valid request has no body and includes this path and header:

```
POST /v1/organizations/users/user_01AbCdEfGhIjKlMnOpQrSt/sign_out
anthropic-beta: admin-user-sign-out-2026-10-08
```

Errors use the standard Claude API shape. The top-level `type` is `error`, the `error` object holds `type` and `message`, a `request_id` accompanies it, and the specific code sits in `error.details.error_code`.

**Cases**

1. A raw HTTP script leaves out the `anthropic-beta` header.
2. The path contains `jane@example.com` where the ID belongs.
3. The target is the organization's primary owner.
4. The key was created for a parent organization and isn't bound to a single organization.
5. The key carries only `read:members`.
6. The ID is well formed but belongs to someone outside the organization.

**Answers**

1. The status is 400, and the message names the missing value.
2. This is also a plain 400, because the `id` in the path must start with `user_`.
3. The status is 400 with the code `cannot_sign_out_primary_owner`. No one in the organization can do this, even from the Members page. The primary owner signs out their own sessions from their account settings in claude.ai.
4. The status is 401, which also covers a key that is missing, invalid, or deleted.
5. The status is 403, since sign-out needs `write:members`.
6. The status is 404, meaning no member with that ID is in your organization.

One more 400 exists. The code `organization_not_enrolled_in_beta` means that the endpoint isn't available to your organization. Several causes share the 400 status, so read `error.details.error_code` and the message before changing anything.